**Highest-fabrication pinpoints named by the claude-for-legal worker-classification skill**

The worker-classification skill in Anthropic's claude-for-legal repository lists the pinpoint citations most at risk of fabrication in classification analyses. They are ABC-test codifications, state carve-out subsections (its example is CA Lab. Code §§ 2775/2776/2783), element counts in B2B exemptions, and purpose-specific test selection. The list appears in sample wording for the reviewer note, used when no research connector was available and cites come from training knowledge. Reviewers are told to "spot-check those first."